A drone-mapping company writes its services in Rust, and one engineer is asked to automate connecting a Google Cloud bucket to Claude. He adds the Anthropic crate the plain way and then can't find the organization-management methods he needs.

They have to be switched on. The job is customer-owned storage setup for Enterprise Frontier Safeguards (EFS), in beta on Claude Platform, which keeps a workspace's Sealed Safety Data in a bucket in the company's cloud account. It runs through the Admin API, and the Anthropic Rust SDK offers its Admin API methods behind the `admin` feature:

```bash
cargo add anthropic --features admin
```

With that done, he sets `ANTHROPIC_AUTH_TOKEN` to an access token with the `org:admin` scope, from an account with the admin role. He also unsets `ANTHROPIC_API_KEY`, since the SDK sends the API key when both exist.